An estimator in a price negotiation has to know precisely how much room is left, and a margin folded into other figures would hide it. Margin therefore gets a separate line, calculated under whatever rules the plant has configured. Only the internal cost sheet carries that line, and the quote sent to the customer omits it. Anthropic's Claude for Manufacturing plugin sets this rule for make-to-order jobs in its quote-build skill.